The continuation message in a fallback credit retry is the assistant turn, built from refused content, that lets a second model finish an answer. Fallback credit is a Claude Messages API beta (`fallback-credit-2026-07-01`), and continuing applies when `fallback_has_prefill_claim` is `true`. Two cleanups come in order: drop tool calls lacking a result, then trim trailing whitespace. In the Python SDK:

```python
def continuation(content: list[BetaContentBlock]) -> BetaMessageParam:
    blocks = [block for block in content if block.type != "tool_use"]
    if blocks and blocks[-1].type == "text":
        blocks[-1] = blocks[-1].model_copy(update={"text": blocks[-1].text.rstrip()})
    return {"role": "assistant", "content": blocks}
```

Append the returned message to the end of `messages`.